**Timeline: what happens around a Sign in with Claude switch to RS256**

This example follows an app whose sign-in library can't verify ES256, the algorithm that Anthropic uses by default for Sign in with Claude ID tokens. The clock times are illustrative. The feature is in beta and its behavior can change.

**09:58.** A person with the Admin role in the Claude Console organization opens the app from the OAuth apps page, https://platform.claude.com/customers/oauth-apps. The Admin role is required for this change.

**10:00.** On the **Settings** tab, the Admin sets **ID token signing algorithm** to **RS256** and clicks **Save changes**.

**10:00 to 10:02.** The switch takes effect within 2 minutes. An ID token issued before it completes might carry an ES256 or an RS256 signature. A library that accepts only one algorithm might reject a sign-in here, so an app that is able to accept both should do so. A second service on this team verifies signatures by hand, and it allows both values in the header's `alg` field for the length of the switch.

**After 10:02.** Anthropic signs with RS256, for token refreshes as well as new sign-ins. The hand-written verifier returns to its usual rule: `alg` must equal the algorithm shown on the **Settings** tab, now RS256, and every other value is rejected.

**Unchanged throughout.** Each user's `sub` value in the ID token is the same as before, and refresh tokens issued earlier have not been revoked.

**If the team reverses course.** Setting **ID token signing algorithm** to **ES256** switches the app back.